**Machine-readable plugin and auth output in Claude Code**

Scripts that manage Claude Code plugins got more JSON to work with on September 10, 2026, in version 2.1.268. Error and note details for a listed plugin appeared in the per-row fields `errorDetails` and `noteDetails`:

```
claude plugin list --json
```

The configuration directory appeared as `configDirectory` in the authentication status output:

```
claude auth status --json
```

For scripts that install, uninstall, update, enable or disable a plugin, the matching `claude plugin` subcommands began accepting `--json`.